The **Allowed Google hosts** field in Claude Tag's **Connect a Google Cloud identity** dialog lists the Google API hosts that Claude needs, for example `storage.googleapis.com`. Each entry must be `googleapis.com`, a subdomain of `googleapis.com`, or a subdomain of `clients6.google.com`. Google API hosts serve every Google Cloud project, so an admin needs to take that sharing into account before choosing which hosts to enter.